**Decision guide: does Tech Innovation fit, and which color goes where?**

The `theme-factory` skill in Anthropic's `anthropics/skills` GitHub repository defines a theme named Tech Innovation in the file `skills/theme-factory/themes/tech-innovation.md`. Two sets of questions help in deciding whether and how to use it.

*Does the material match?* The theme lists what it is best used for, so check the project against that list:

- Material for a tech startup
- A software launch
- An innovation showcase
- An AI/ML presentation (artificial intelligence and machine learning)
- Digital transformation content

*Does the look match?* Tech Innovation describes itself as bold and modern, with high-contrast colors intended for cutting-edge technology presentations. A presenter who wants that style, and whose subject is on the list above, falls within the theme's stated purpose.

Once the theme is chosen, each design need maps to one color. When an element calls for the primary accent, the answer is Electric Blue, hex code `#0066ff`. When something needs a bright highlight, Neon Cyan at `#00ffff` fills that role. A deep background takes Dark Gray, `#1e1e1e`. Clean text and contrast come from White, `#ffffff`.

Consider a team preparing slides for a software launch. Its subject appears in the theme's list of uses. Following the stated roles, a slide would have a Dark Gray background with White text, Electric Blue as its main accent, and Neon Cyan on an item to be highlighted.